**I'm new to this. I gather the Signeasy plugin for Claude handles documents and templates too, and even has something for download links. Did I understand that correctly?**

You did. The Signeasy plugin's page in the Claude marketplace lists four document tools and two template tools. On the document side are `signeasy_list_documents`, `signeasy_list_document_sources`, `signeasy_get_document_signers` and `signeasy_get_document_download_url`, the last being the download-link tool you heard about. For templates, the listing names `signeasy_list_templates` and `signeasy_get_template_details`. These six are among the 24 tools shown for the plugin.